# Review Notes on a Draft Guide to Linked Billing

A colleague drafted an internal guide to linked billing, the beta feature that lets a Claude Console organization pay Anthropic directly for Claude usage in a third-party app. Five statements need correcting.

> "Any Claude customer can link an app."

Incorrect. Subscription plans (Pro, Max, Ultra, Team, and Enterprise) can't be linked. Neither can organizations that get Claude through a cloud provider such as Bedrock, Vertex AI, or Foundry, or Console organizations that pay through the AWS, Google Cloud, or Azure marketplace.

> "A signed BAA carries over to linked requests."

It doesn't. Those requests run in the app's organization, outside the customer's business associate agreement, encryption keys, and retention settings, including zero data retention. Organizations with HIPAA, FERPA, or CMEK requirements can't link during the beta.

> "Start linking in the Console and skip the limit."

Linking begins with a button in the app. You then sign in to Claude, pick the organization, set a monthly spend limit or select "Continue without a limit," review the approval screen, and select "Link and authorize." Apps in testing require a limit of $50 or less. Admin and Billing members usually receive a confirmation email.

> "Admins are always warned before an app is cut off."

Emails go to admins at 80% and 100% of an app's limit, but a $0 limit sends none and some organizations don't get them.

> "Only we can unlink."

An Admin or Billing user can unlink on the Linked platforms page, and some apps allow it from inside. The app's team can also do it, possibly without an email to Admin and Billing members, who usually get one when the organization unlinks. The app shows as Unlinked in every case.